**Four kinds of rule each transaction should match**

Any transaction on Tres Finance should be matched by at least four kinds of ERP rule. It needs an inventory rule, which may be specific to its asset or a catch-all. It also needs either an income rule or an expense rule, plus a fee rule and a rule for gain/loss. A rule set meeting this bar for every transaction has what the tres-erp-rule-suggestions skill of the TRES Finance plugin calls full coverage.